A project manager has a portfolio meeting coming up and must explain why the team ran two similar mouse studies. Her Benchling account is already connected to Claude through the Benchling connector, but she is staring at an empty chat box, unsure what to type first.

A preclinical study comparison in Claude starts with two things: which studies to compare and what to understand about them. A working first prompt looks like this:

```
Summarize the study designs for ST042 and ST043 and how they're different, including a table indicating key differences. Link all my notebook entries and sources.
```

The prompt names both studies, states the question about their designs, asks for a table, and requests links to the underlying records. She replaces ST042 and ST043 with her own study names and sends it to Claude.